**Q: Say I have one Zoom user in mind. How do I see which apps they've asked for, and can I switch their subscription to an app on or off?**

Two Zoom Marketplace API operations handle this, both starting from the user's ID. `GET /marketplace/users/{userId}/apps` gets a user's app requests, under the operation ID `getUserAppRequests`. `PATCH /marketplace/users/{userId}/apps/{appId}/subscription` enables or disables a user's app subscription, so a single operation covers both directions. Its operation ID, which includes a slash, is `Enable/Disableuserappsubscription`, and its path needs both a user ID and an app ID. The Zoom plugin's Marketplace reference in Anthropic's knowledge-work-plugins repository lists both under the App tag.